Suggesting a change and making a change are different kinds of help. An application may want the second kind: Claude looks at the actual file, requests the edit and creates new files where they are needed, whether the material is a Python script or some other text document. On the Claude API, the feature that provides this viewing, creating and editing is the Anthropic-defined text editor tool, supplied under the name `str_replace_based_edit_tool`.